# A pairing session about where a worker can run

Priya and Tomás were deciding which machines could host a self-hosted worker for Claude Managed Agents, which is in beta. A worker is the process that serves a `self_hosted` environment's queue.

**Tomás:** Our smallest Linux image keeps Bash in `/usr/local/bin`, and `bash` resolves fine in a shell there. Is that enough?

**Priya:** It isn't. The worker's `bash` tool launches `/bin/bash` directly and never looks at `PATH`. Every worker type needs Bash at exactly that location, on either Linux or macOS.

**Tomás:** Then my Mac qualifies. I installed a newer Bash on it last year.

**Priya:** The Mac qualifies, but the tool gets the system Bash 3.2, since that is what `/bin/bash` is on macOS. You also can't `mkdir /workspace` there, because the root volume is read-only. Point the working directory at something writable, for instance a `workspace` folder in your home directory.

**Tomás:** I'd planned to use the TypeScript SDK worker. What does it add?

**Priya:** Node.js 22 or later, and both `unzip` and `tar`. Unlike Bash, those two only have to be on the `PATH`.

**Tomás:** The small image has no `unzip`.

**Priya:** Install it, or switch to the Python SDK or Go SDK worker. Those two unpack archives with their standard libraries and call for no extra binaries.

**Tomás:** And if we attach memory stores later?

**Priya:** They come with requirements of their own on top of everything we just listed. On your Mac, you have to prepare the host before you can use them.